**Worked example: switching the `ant` CLI from the Claude API to Claude Models on Google Cloud (Anthropic managed)**

A developer has been using the `ant` CLI with the Claude API and now wants it to call Claude Models on Google Cloud (Anthropic managed). Her shell still has `ANTHROPIC_PROFILE`, `ANTHROPIC_ORGANIZATION_ID`, and `ANTHROPIC_WORKSPACE_ID` set.

The first two can interfere with credentials. A configuration profile or one of Anthropic's federation variables can be used instead of the Google Cloud settings, as can an API key or authentication token. `ANTHROPIC_ORGANIZATION_ID` is one of five federation variables, and having only some of them set stops the CLI with an error. Naming a nonexistent profile does the same. Where several credentials coexist, a printed note says which one the CLI chose.

The third would be sent as an `anthropic-workspace-id` header, which requests to this offering must not include. She clears the leftovers and sets the Google Cloud values:

```bash
unset ANTHROPIC_PROFILE ANTHROPIC_WORKSPACE_ID
unset ANTHROPIC_FEDERATION_RULE_ID ANTHROPIC_ORGANIZATION_ID \
  ANTHROPIC_SERVICE_ACCOUNT_ID ANTHROPIC_IDENTITY_TOKEN \
  ANTHROPIC_IDENTITY_TOKEN_FILE
export ANTHROPIC_GOOGLE_CLOUD_PROJECT=my-project-id
export ANTHROPIC_GOOGLE_CLOUD_WORKSPACE_ID=my-workspace-id
gcloud auth application-default login
```

She also stops passing `--profile` and `--workspace-id`. The flag `--google-cloud-workspace-id` is the alternative to the workspace variable.

The login step is needed because, for this offering, `ant` gets its token only from Application Default Credentials. It offers no token provider, credentials object, or way to skip authentication, and it doesn't route these requests to `--base-url` or `ANTHROPIC_BASE_URL`.